`ant` is the name of Anthropic's command-line client for the Claude API, also called the `ant` CLI (command-line interface). Its launch date was April 8, 2026. The launch announcement listed three things that the client enabled: faster interaction with the Claude API, native integration with Claude Code, and versioning of API resources in YAML files.